**We've had v0.x of Claude Code Action in our workflows for a while. I've heard most setups keep working on v1.0. Is that so, and where are the upgrade steps?**

That matches what the project says. According to the README of anthropics/claude-code-action, v1.0 of Claude Code Action simplifies configuration while maintaining compatibility with most existing setups. Note that the claim is "most", not all. The upgrade steps are in the repository's Migration Guide, which gives step-by-step instructions for updating workflows from v0.x to v1.0.